**Q: I'm pretty new to all this and my time is tight. If I sit down with the webinar about how Notion builds software with Claude Code, what would I actually come away knowing?**

The claude.com page for "Building with Claude Code: Inside Notion's AI development workflow" lists four learning topics:

- Notion's priorities for its GenAI (generative AI) infrastructure, and how the company approaches AI development
- How to use Claude Code with Notion through MCP (Model Context Protocol)
- Notion's experience as a Claude Code design partner, and the feedback that shaped the product
- How Notion engineers use Claude Code in their daily workflows

Three of these describe Notion's own priorities and practice. The MCP topic is framed as a how-to for using the two products together.